# Choosing How to Give Feedback in Claude Code

Claude Code has several feedback paths, and they differ in what leaves your machine and how long Anthropic keeps it.

**You only want to say how the session went.** Answer the session quality survey, the prompt that reads "How is Claude doing this session?". Any response, "Dismiss" included, records your rating and nothing more. No transcript, input, output, or other session data is collected or stored by this prompt. It is a plain product satisfaction metric, which sets it apart from thumbs up/down feedback and `/feedback` reports.

**You are willing to let Anthropic read this session.** After rating, you may be asked "Can Anthropic look at your session transcript to help us improve Claude Code?". Choosing Yes uploads the conversation transcript, any subagent transcripts, and the raw session log file, and Anthropic keeps them for up to 6 months. Known API key and token patterns are redacted first, while source code, file contents, and other conversation content go as-is. On Amazon Bedrock, Google Cloud's Agent Platform, Microsoft Foundry, and signed-in Claude apps gateway sessions, Yes saves a local archive instead of uploading.

**You would rather not share.** No declines and sends nothing. Don't ask again declines and ends the question for future sessions. An upload happens only on an explicit Yes.

**You want to report something specific.** Run `/feedback`. Anthropic may use what you send to improve its products and services. Transcripts shared this way are retained for 5 years, and the same period covers `/bug` and `/share`, since both report through the same path.

Survey answers, including transcripts submitted after the rating, cannot be used to train Anthropic's AI models and leave your data training preferences unchanged.